**Real-time data in the Allium connector for Claude: what's covered?**

Allium's listing in the Claude marketplace names four areas for its real-time APIs: token prices, wallet balances, holdings P&L (profit and loss), and Hyperliquid markets. These sit alongside the connector's other routes to blockchain data, which are SQL across 135+ chains and ready-made metrics. One of the listing's example requests, "Show this wallet's holdings and P&L," touches the same subjects as the wallet and holdings APIs. The coverage described here is the listing's own claim about the connector.